**Does the "might go to Anthropic-managed storage" warning apply to every workspace turning on EFS?**

*We have a Legacy ZDR arrangement, with old workspaces on it and new ones planned.*

It applies to almost all of them. When you enable Enterprise Frontier Safeguards (EFS, in beta on Claude Platform), Sealed Safety Data, meaning encrypted prompts, responses, and model reasoning, might go to Anthropic-managed storage until your bucket selection takes effect.

One case is excepted: an existing workspace on **Legacy ZDR** (Zero Data Retention) that receives its first bucket during EFS setup. While that selection is pending, Anthropic retains no more of the workspace's data than it would on Legacy ZDR.

Your planned workspaces don't qualify. A new workspace falls under the general warning even when the organization has Legacy ZDR.